**A pairing session: moving a server off streaming**

Two engineers look after a self-hosted Claude Managed Agents server. Their model gateway refuses streamed calls, which makes every turn fail, and they've found no way to make it accept them.

"So I set `inference.gateway.streaming` to `false` and we're finished?" the newer engineer asked.

"That's the last of three steps," her colleague said. "Which provider are we on?"

"Not `gateway`."

"Then our replies would stream regardless. Only the `gateway` provider can run with streaming off, so we have to switch to it. Before that, look through our settings for anything that `gateway` doesn't accept."

She found `inference.model_fallback`. "Can it stay, unused?"

"No. Leave it in and the server won't start. Take it out first, and switch providers afterward."

"Is that step one?"

"Step two. Step one happens outside our server. The read timeouts on the gateway, and on its proxies, have to go up to match `limits.model_call_timeout`. We never changed that limit, so it's at the default of 20 minutes."

She wrote down the plan:

1. Raise the read timeouts of the gateway and its proxies to 20 minutes, matching `limits.model_call_timeout`.
2. Remove `inference.model_fallback` and any other setting that `gateway` doesn't accept, and then switch to the `gateway` provider.
3. Set `inference.gateway.streaming` to `false` and apply the change.

"What would we see if we skipped the first one?" she asked.

"Long replies could fail while short ones work. Without streaming, the fix for that symptom is raising those same read timeouts."